On a phone screen, a woodworking cut-list planner has room for one status line while Claude works out how to divide a sheet of plywood. The developer rotates canned phrases such as "Measuring boards" on a timer, and they have no link to what Claude is doing.

Thinking titles on the Claude API show what Claude is working on, and they are requested in place of thinking summaries. Set `display` to `"titles"` in the `thinking` field and send the `thinking-display-titles-2026-12-01` beta, which that value needs.

Two limits shape the interface. Only streaming requests get thinking titles, so the planner has to stream. Not every thinking block gets a title, so the status line needs a fallback. Titles are useful on Claude Opus 5.6 and Claude Sonnet 5.6, where each summary arrives only after the reasoning ends.